**Three questions about token limits on Claude Platform**

*Our replies take too long. Can we lower `max_tokens` until they get faster?*

That is the wrong use of the parameter. In the Claude API, `max_tokens` is a hard ceiling on a single response. The API enforces it and the model cannot see it. With thinking turned on, thinking and tool calls draw from the same ceiling as the visible text, so a small value can run out before the answer has started. Keep it as a backstop, set above what healthy requests need.

*Is there a token limit that the model can plan around?*

Yes, a task budget. An agent loop sends many requests to finish one task, and a task budget is a single token allowance that all of those requests draw on together. The model watches the count fall and can pace its work to it. This makes the budget a signal rather than a stop: nothing enforces it. It is a good fit for loops that run with nobody watching. Because it counts tokens, its effect on elapsed seconds is only indirect, and when a user is waiting a limit counted in seconds matches the problem better.

*What goes wrong with a task budget?*

Two things. The first is a value that is too small: the model may then quit early or deliver a reduced version of the task. Run your eval after setting a budget, since pressure to finish can cost quality. The second is an adjustment partway through. Changing the budget while a task is in progress invalidates the prompt cache, the stored prefix of the prompt that later requests would otherwise reuse. Choose the value before the task begins and leave it in place.